**The first call with `cache_control` creates the cache**

The first Claude API call that includes `cache_control`, the parameter that enables prompt caching on a content block, creates the cache entry. It gains nothing from that entry yet, since all tokens still have to be processed, and its timing is similar to a non-cached call. The tokens are stored for future use. In the Claude Cookbook tutorial of August 14, 2024, this call took 5.96 seconds on `claude-sonnet-4-5`, against 6.86 seconds without caching.